**Anatomy of a per-user token usage response**

Organizations on a Claude Enterprise plan can rank their members by token consumption with `GET /v1/organizations/analytics/user_usage_report`. The call needs an API key with the `read:analytics` scope and accepts an optional `anthropic-version` header. It is one of the legacy Claude Enterprise usage and cost reports, and new integrations should use `GET /v1/organizations/analytics/usage` in the Usage and Cost Analytics API instead.

Five fields sit at the top level of the response: `data`, `data_refreshed_at`, `has_more`, `next_page` and `organization_id`, which identifies the organization.

The `data` array holds the rows of the current page, ranked by the `order_by` metric in the `order` direction. In the simplest query each user has one row. Adding `group_by[]` or `bucket_width` can spread one user's usage over several rows. A row's `actor` object names the user that the usage is attributed to, and it is always a `user_actor`.

Every row carries the same measurements:

- `uncached_input_tokens`: uncached input tokens processed
- `cache_creation`: input tokens for cache creation
- `cache_read_input_tokens`: input tokens read from the cache
- `output_tokens`: output tokens generated
- `total_tokens`: the count across all token types, which the default `order_by` sorts on
- `requests`: API requests in the row's scope
- `server_tool_use.web_search_requests`: web search requests made

Time appears on a row only when `bucket_width` is set. Then `starting_at` (inclusive) and `ending_at` (exclusive) are RFC 3339 timestamps that bound the row's UTC time bucket, and `ending_at` equals `starting_at` plus one `bucket_width`. With no `bucket_width`, both row fields are null, and each row aggregates the requested range after the requested `starting_at` and `ending_at` are each rounded down to the hour.